**No command, no drawing, no change: did the mod load?**

When a Claude Code mod adds nothing visible, open `/plugin` and read the `mods active` line. A missing name there means the hooks module never loaded. Next, search the debug log for a refusal, which looks like this one for a mod loaded through `--plugin-dir`:

```text
hooks module first-mod@inline not loaded: disableAllHooks in managed settings
```

Everything after `not loaded:` is the reason. That line exists when Claude Code refused the module; without it, another cause needs to be found.